A developer at a logistics company keeps a shipment-tracking MCP server in the company's Kubernetes cluster and wants Claude to call its tools. She has heard that Claude Platform can attach such servers through a tunnel, and she plans to have it running by the afternoon.

The feature she wants is MCP tunnels, and she has one step to take before any installation. MCP tunnels on Claude Platform are in research preview, so access has to be requested first, using the form at `https://claude.com/form/mcp-tunnels`. With access granted, she can install the tunnel stack on her cluster with the Anthropic Helm chart, which attaches it to a tunnel and routes traffic to her MCP servers. Her project plan should put the access request ahead of the deployment work.